**Q: What does the alternatives brief in Claude for Financial Advisors request from CAISey?**

A: The template in the plugin's `ask-caisey.md` asks CAISey, CAIS's assistant, to list every alternative investment position for a household, giving:

- account, fund name and share class, manager and strategy, and whether it is a drawdown fund or an evergreen or interval fund
- commitment, called to date, unfunded commitment and NAV, each with its as-of date
- capital calls, contributions, distributions, subscriptions and redemptions since the window's start, with dates and amounts
- upcoming capital calls, with amount and due date
- lockup and redemption terms
- IRR, TVPI, DPI and RVPI, each marked net or gross

The follow-up reads "For the same positions, please give {missing}. Please name the household you are answering about.", where `{missing}` is the unstated fields.